Rosa, a senior developer with broad rights in GitHub, asks Claude in the team channel to make a change in a repository that she edits daily. Claude can't do it, and she is puzzled, because her own permissions clearly cover the change.

Her permissions are not the ones in use. The channel reaches GitHub through a team connection, which is a tool linked to the channel for Claude Tag. In a team connection, Claude can do only what Claude's own account in that tool allows, and the admin sets up that account. Rosa should take the access question to the admin.

The same rule determines attribution. Anything Claude does through the team connection appears under Claude's account, not under the name of the person who asked. A pull request that Rosa requests this way shows up as Claude's.